**What `cache_miss_reason.type` can tell you**

`diagnostics.cache_miss_reason.type` carries the finding of cache diagnostics, the opt-in server-side request comparison that the Claude API offers on some platforms. On turns after the first, it identifies where the current request departed from the previous one: the model, the system prompt, the tools, or the message history. Two results are of a different kind. `previous_message_not_found` and `unavailable` both indicate that no comparison took place, so neither points at any part of the prompt.